Which setting decides how much Claude Fable 5.2 reasons before it answers? It isn't `thinking`. Adaptive thinking runs on every Messages API request to this model, so that parameter is either omitted or given the value `{"type": "adaptive"}`. Depth is chosen on a five-step scale that runs from `low` through `medium`, `high`, and `xhigh` up to `max`, with `high` as the API default. That scale belongs to the effort parameter.